**Q: Our older TypeScript Agent SDK code calls `setMaxThinkingTokens()` all over the place. That's still the recommended way to control thinking, right?**

Not anymore. `setMaxThinkingTokens()` on the `Query` object is deprecated, and the `thinking` option is what you should use instead. The method changes the session's maximum thinking tokens and accepts a number or `null`.

The `null` case matters while you migrate. Passing `null` undoes any earlier calls to the method and restores whichever setting the session began with, either its `thinking` option or its `maxThinkingTokens` option:

```typescript
// q is the Query object returned by query()
await q.setMaxThinkingTokens(null);
```

For new code, configure `thinking` in the options you give `query()`.